Getting the reply text out of a successful Message Batch request on the Claude API takes two steps in Python. First confirm that the result's type is `"succeeded"`, then search the message's content blocks for the first one whose `type` is `"text"`, defaulting to `""`. For a `result` yielded by `client.messages.batches.results(...)`, the message to search sits at `result.result.message`.

```python
if result.result.type == "succeeded":
    msg = result.result.message
    text = next((b.text for b in msg.content if b.type == "text"), "")
```